**Q: I told Claude I had nothing connected before running a client prep. Will it skip the risk analytics on my word, or do I have to ask for them separately?**

Neither. The `/pre-meeting` skill in Anthropic's Claude for Financial Advisors plugin says that an advisor's statement that nothing is connected is not the check, so Claude is to look for the portfolio analytics platform's tools anyway (BlackRock Advisor Center is the example). If they are there, the analytics run as part of the prep and are not merely offered. Where a new portfolio has to be saved, the one thing they wait on is your agreement to that save. If the platform isn't connected, that material is omitted entirely, with no "pending" marker or gap line, and the rest of the document is unaffected.